Concert fans email a ticketing startup about seat changes, and Claude Opus 4.7 on Amazon Bedrock extracts the order number at once, with no reasoning step. A new partner wants the same service on Microsoft Foundry and asks whether the setup carries over unchanged.

The answer depends on which Foundry hosting the partner uses. Turning off thinking, set through `thinking.type` on the Messages API, is available for Claude Opus 4.7 on Microsoft Foundry (hosted on Anthropic). It is not listed for Claude Opus 4.7 on Microsoft Foundry (hosted on Azure).

Elsewhere the model is covered: the Claude API, Amazon Bedrock, Amazon Bedrock (bedrock-runtime), Claude Platform on AWS and Claude Models on Google Cloud (Anthropic managed and Google managed). For an Azure-hosted partner, the listed Opus options are Claude Opus 4.8 and Claude Opus 5, the latter taking `disabled` at `high` effort or lower.